**Q: vidIQ connector, per-video tools. Names?**

The video-related tools listed for the vidIQ connector in the Claude marketplace include these six:

```
vidiq_video_stats
vidiq_get_videos_by_ids
vidiq_video_transcript
vidiq_video_comments
vidiq_similar_videos
vidiq_similar_thumbnails
```

Three of them start with vidiq_video_ and end in stats, transcript and comments, which correspond to the listing's statement that Claude can research YouTube transcripts, comments and performance data. Two carry "similar" in their names, one ending in videos (vidiq_similar_videos) and one in thumbnails (vidiq_similar_thumbnails). The remaining tool, vidiq_get_videos_by_ids, is named for getting videos by their IDs.